**What happens when an MCP tool returns a huge result? Does the agent lose the rest?**

Nothing is lost. In Claude Managed Agents (beta), a result from a Model Context Protocol (MCP) tool that runs past 100,000 characters, roughly 25,000 tokens, gets saved to a file in the sandbox automatically. You don't have to configure or trigger that write yourself.

In place of the whole result, the model is handed a shortened preview together with the path of that file. When the preview doesn't contain enough, the model can open the file at that path and read the complete output.